**Credentials step for `check-session-health`**

The `check-session-health` job in `issue-poller.yml`, part of the archived anthropics/riv2025-long-horizon-coding-agent-demo repository, is fixed by adding `role-to-assume` and `role-duration-seconds: 900` to its `Configure AWS credentials` step. LEARNINGS.md shows the step as follows, with `<REGION>` standing for the target AWS region:

```yaml
- name: Configure AWS credentials
  uses: aws-actions/configure-aws-credentials@v4
  with:
    aws-access-key-id: ${{ secrets.AWS_ACCESS_KEY_ID }}
    aws-secret-access-key: ${{ secrets.AWS_SECRET_ACCESS_KEY }}
    aws-region: <REGION>
    role-to-assume: ${{ secrets.AWS_AGENTCORE_ROLE_ARN }}
    role-duration-seconds: 900
```

The assumed role must also have the `cloudwatch:GetMetricStatistics` and `ssm:GetParameter` permissions.